**How to complete the Data Note in a `/pre-meeting` document**

The Data Note sits directly under the Executive Summary in the review prep template of Claude for Financial Advisors, Anthropic's plugin for advisors. It records where the numbers came from and what they are measured against. It has five lines, and three of them appear only under a condition.

**Step 1: Sources and as-of.** List every system that was read, the as-of date that system states, and any source link its read returned.

**Step 2: Analytics subject.** Give the name and date of the saved portfolio the analytics ran on, or write "built from today's holdings". Drop the line if no analytics ran.

**Step 3: Figures computed on.** State the dollar total and what it excludes. Any position that was proxied or left out at the advisor's direction is named along with its value. An account outside the confirmed set does not qualify as an exclusion and must never be named here. With nothing excluded, the line goes.

**Step 4: Reference.** Choose one of the four forms that the template gives (IPS stands for investment policy statement):

```
IPS dated [date] | assigned model [name], as of [date] | stated tolerance captured by [the meeting-intelligence tool] | no stated reference on file
```

Reuse the chosen wording exactly wherever a figure carries a reference, the Executive Summary included.

**Step 5: Fee basis.** Write this line only when the document includes a read that carries the analytics platform's own advisory-fee assumption. Say what the assumption is and how it differs from the reported performance further down. In every other case, leave the line out.